After her scanning skill came second in a blind comparison, Fatima asks what in the skill held it back. Was something worded badly, or was something missing altogether?

The skill-creator plugin's Post-hoc Analyzer agent takes this up in Step 6, identifying loser weaknesses. It looks at four candidates: ambiguous instructions that led to suboptimal choices, missing tools or scripts that forced workarounds, gaps in edge case coverage, and poor error handling that caused failures. Findings are recorded in the `loser_weaknesses` array of its JSON analysis. The template's samples include these:

```json
"loser_weaknesses": [
  "Vague instruction 'process the document appropriately' led to inconsistent behavior",
  "No script for validation, agent had to improvise and made errors"
]
```

Each sample names a flaw in the skill and the effect it had on the run.